Step 3 of the Early Reachability Audit in the Claude Security plugin for Claude Code walks the early-reachable attack surface by tracing forward from every entry point. File names, docs and configuration intent may never be the basis for asserting reachability; Claude has to trace the actual code path and record it. An item whose trace cannot be completed is unproven. It is excluded from every claim and count, and it appears in a separate list with whatever blocked the trace.